Because workloads on the Claude API differ from one another, a technique that shortened waits elsewhere proves nothing about a given application. Evidence has to come from that application's own workload: a timing that shows a shorter wait, plus a run of the project's quality eval that shows answers held up. Familiar techniques such as streaming, caching and limits face this same test. The first ground rule of `/claude-api latency-optimize`, a workflow in the claude-api skill, reserves the label "win" for changes that pass on both counts.